**I keep seeing `tool_use`, `tool_result` and `is_error` in a codebase I inherited. How do they fit together?**

Those three identifiers map to the three jobs involved in handling a tool call with Claude. First, the code parses `tool_use` blocks, which represent Claude's calls to your tools. Second, it formats `tool_result` responses, which carry each tool's outcome back. Third, it handles errors with `is_error`.

If the inherited code does all of this by hand, you are looking at a manual loop. The SDK's tool runner, a beta feature, automates the agentic loop and error wrapping. Before replacing anything, check why the loop is manual: human-in-the-loop approval, custom logging and conditional execution are the cases where a manual loop is the recommended choice over the tool runner.